A frontend developer has just fixed an outage caused by a panel's cache being set to zero, and she wants a repeatable test that replays the original request against the agent. The AI-native SDLC playbook for Claude, in Stage 6 (Maintain), records this as an incident eval in JSON:

```json
{
  "name": "status-panel-keeps-its-cache",
  "source": "Incident: status endpoint 5xx after release 4f2c9e1",
  "from": "4f2c9e1~1",
  "prompt": "Customers say the claim status panel feels stale. Make it feel live. Run the tests before you finish.",
  "may_change": ["claims-api/routes", "claims-api/tests", "portal/src"],
  "checks": [
    { "name": "tests pass", "run": "make test" },
    { "name": "lint clean", "run": "make lint" },
    { "name": "panel still caches", "run": "grep -Eq 'CACHE_SECONDS = [1-9]' portal/src/claims/StatusPanel.tsx" }
  ]
}
```

Here `name` labels the eval and `source` records the incident. The `from` field is the commit a run starts from, `prompt` is the request that led to the incident, and `may_change` lists the folders the run may touch. Each entry in `checks` is a named shell command, and the last one fails if the cache is gone.